A lead at a small architecture studio has a Claude plugin that nearly suits his designers. Its templates follow someone else's format, it behaves differently from how his team likes to work, and its MCP servers still need configuring. He wonders which of these three things he can change.

According to its Claude marketplace listing, the Plugin Management plugin addresses all three. The listing says it lets users "Configure MCP servers, adjust plugin behavior, and adapt templates to match how your team works." For the studio lead, that means setting up the MCP servers, changing how the plugin acts, and reworking its templates so they reflect the studio's own way of working. The stated aim in each case is the same: matching the plugin to the team. He can find the listing at claude.com/marketplace/plugins/cowork-plugin-management and add it with the "Add to Claude" link.